Each of two measured Claude migration programs left an inexpensive question unasked. One, on an ordinary-workload eval, did not check the tier beneath its winning tier. The other, on a frontier-hard eval, skipped the mid tier at low effort, a configuration with a lower projected cost than the cells that program actually ran. Both gaps are covered by moving down one tier after every pass, which is a built-in move of the model × effort walk.